**The `ai-readiness` Workflow in Sequence**

Anthropic's anthropics/financial-services repository gives its private-equity `ai-readiness` skill five steps, run in this order.

**Step 1: Connect to Portfolio Data.** Claude opens by asking the user where the portfolio materials live; the instruction is "Don't assume — offer the options". The choices are MCP servers (data room, SharePoint, Google Drive, or a portfolio-ops database if connected), a folder path on local disk, or uploaded PDF, PowerPoint or Excel files. Claude then pulls quarterly updates, board decks and financials, and notes each company's sector, revenue, headcount by function, mentioned tech stack, and AI or automation initiatives already under way.

**Step 2: Per-Company Scan.** Each company faces three gate questions on data, ownership and a 30-day pilot, and is marked Go or Wait.

**Step 3: Rank Across the Portfolio.** All opportunities are stacked into one list. This is the part that drops out when the user supplies only one company, although the scan itself still runs.

**Step 4: Find the Replays.** A replay is one successful play run at multiple companies, which the skill regards as the portfolio's highest-leverage move. Claude looks for companies sharing a sector and function (one implementation serves two deployments), for fast followers that can adopt a tool already working at another company, and for several companies buying the same tool, which opens a pricing conversation with the vendor. Every replay names the lead company that proves the play and the followers that copy it.

**Step 5: Output.** Claude produces one page for the operating partner, structured for a portfolio review.